On Monday a paralegal has a supplier agreement to go through, a confidentiality agreement waiting behind it, and a question about the law of another country. She doubts that one general set of AI instructions would suit all three jobs.

Lawve AI, a plugin in the Claude marketplace, organizes its library job by job. Its listing says that every skill, meaning a set of practitioner-authored instructions, covers a specific workflow. The examples it names are contract review, NDA analysis, GDPR compliance, legal drafting and jurisdiction-specific research. Her three tasks line up with three of those: contract review for the supplier agreement, NDA analysis for the confidentiality agreement, and jurisdiction-specific research for the foreign-law question. Since each skill is tied to one workflow, she would search the Lawve AI catalog from inside Claude for the skill that fits each task in turn.